`jwks_polling_disabled_at` is a read-only attribute of the Anthropic Terraform provider's `anthropic_federation_issuer` resource. If it is set, Anthropic's JWKS poller has paused polling for the issuer after repeated fetch failures. Once the upstream JWKS endpoint is fixed, polling is re-enabled by sending this through the issuer update endpoint (POST):

```
jwks_polling_disabled: false
```

An OAuth caller cannot send it when the issuer backs a rule with any scope other than `workspace:developer` or `workspace:inference`. A Console session is required in that case.